**Q: We run some internal databases and homegrown MCP servers. With Palo Alto Networks' Idira Secure AI Agents plugin for Claude, we're limited to whatever is in Idira's catalog, right?**

No, the catalog is only one of two options. The plugin's listing says your security team can register an MCP server or database either from Idira's curated catalog or from your own environment, so your internal systems can be added too. Registration is the security team's job, and each server or database is registered in Idira once. After that, Claude reaches it through the Idira Identity Broker, the single governed path that Idira Secure AI Agents uses to connect Claude to registered servers and databases.